**Counting third-party Claude Code plugins without their names**

By default, Claude Code's OpenTelemetry data reports plugins outside the official marketplace and built-in bundle under one placeholder name, `"third-party"`, so counting distinct names can't tell them apart. A count across the fleet is still possible with no names recorded: each plugin's session-start event carries a deterministic hash of its name and marketplace, delivered only to your configured exporter. Count the distinct values of `plugin_id_hash` on `claude_code.plugin_loaded` events.